An engineer at a video game studio is running a playtest-triage agent on Amazon Bedrock. It should recall which bugs it already classified in earlier runs. She wrote instructions telling the agent to look in a folder inside its sandbox for saved notes, but no such folder shows up.

Memory stores, the beta Claude Managed Agents feature that preserves information across sessions, work differently on Amazon Bedrock. There the agent reaches a store through memory tools that the service runs. The store is not a directory mounted in the sandbox, so instructions built around a folder path don't match how access works on that platform.

She should drop the folder assumption and follow AWS's documentation, which covers the setup. Her memory store requests on Bedrock also need the beta header `managed-agents-2026-04-01`, not `agent-memory-2026-07-22`.